`POST /v1/environments` is the Create Environment endpoint in the beta part of the Claude API. It makes a new environment, a resource whose configuration is either Anthropic Cloud or self-hosted. Of its five body parameters, only `name` has to be present. The other four, `config`, `description`, `metadata` and `scope`, can all be left out.

```bash
curl https://api.anthropic.com/v1/environments \
    -H 'Content-Type: application/json' \
    -H 'anthropic-version: 2026-10-21' \
    -H 'anthropic-beta: managed-agents-2026-04-01' \
    -H "Authorization: Bearer $ANTHROPIC_API_KEY" \
    -d '{"name": "python-data-analysis"}'
```